# Design note: scan handling in our plugin release pipeline

Our pipeline publishes plugin versions through the Claude Platform Plugins API. This note records how it treats a content scan, the check reported in a version's `content_scan` object, that blocks a version.

**Assume enforcement.** We cannot detect from any API field whether content scanning is on. The pipeline treats results as blocking unless we know scanning is off. Even when it is off and a scan normally blocks nothing, the result is stored and starts to count if someone later turns scanning on.

**Separate setup from regular builds.** The two stages differ in whether the plugin is pinned, that is, held on a chosen served version (the version members receive).

*Setup.* The plugin may be unpinned, and an upload can then cost members the plugin. Uploading is therefore the last resort, and we take the first case that fits:

1. Another stored version has the wanted content: check that version's scan.
2. The plugin is unpinned and its served version is not withheld: complete setup on the served version, then upload the new one as an ordinary build.
3. Otherwise: upload a new version and check it. An identical result with nothing left to change ends in a support request, not another upload.

*New builds.* The plugin is pinned, so a blocked build leaves members on the served version. This leads to three requirements:

- Each run keeps the ID of the version it uploaded.
- A later run can skip the upload and begin at the scan check with that ID.
- A blocked build does not hold up later uploads, and we drop it from checking after a later build is promoted.